Application code that calls the Claude API through the Anthropic Java SDK receives each response already deserialized into a Java object. On the sending side, the work is to build an instance of the right `Params` class and hand it to the client method that corresponds to it. For a Messages call, the input type is `MessageCreateParams`, the output type is `Message`, and the method that connects them is `client.messages().create(...)`:

```java
MessageCreateParams params = MessageCreateParams.builder()
    .maxTokens(1024L)
    .addUserMessage("Hello, Claude")
    .model(Model.CLAUDE_OPUS_5_6)
    .build();

Message reply = client.messages().create(params);
```